A freelance developer named Priya added an MCP server to Claude herself so that it could reach her file storage service. When she asks Claude to upload a finished PDF there, Claude says the connector is custom or can't be confirmed.

File transfers with connectors, the beta feature for moving files between Claude and connected apps, has two requirements for the app. It must be listed in the connectors directory, and its developer must have added file support. Custom connectors and MCP servers you add yourself don't work with file transfers.

If Priya's service is in the directory, she should remove the connector and add it again from there. Someone working inside an organization can instead ask an Owner or Primary Owner to do that. A directory listing alone isn't enough, since the app's developer still needs to have added file support.